A leaked gateway token lets its reader use your LLM gateway as the Claude for M365 user it belongs to. By default, member users of a Microsoft Entra tenant can read nearly all directory information, and applications with full-profile read permission can see user data too. So credentials such as `gateway_token`, or `azure_api_key` and token-bearing `otlp_headers` values under your own Entra app, do not belong in per-user directory storage. URLs, regions, project IDs, and role ARNs are the kind of value suited to Entra extension attributes.